**Combining precision and recall into one retrieval score**

A retriever with precision 1.0 and recall 0.5 scores about 0.67 under the formula 2 × (Precision × Recall) / (Precision + Recall). Because this is a harmonic mean, the result leans toward the weaker value. Precision here means the fraction of retrieved chunks that are correct, and recall means the fraction of correct chunks that get retrieved. A result of 1 requires both to be perfect, and 0 marks the worst case. In the Claude Cookbook's retrieval augmented generation (RAG) guide, this balanced measure is the F1 score.